**How many time buckets does the Claude usage endpoint allow?**

*Sizing a reporting job against `/v1/organizations/usage_report/messages`. Defaults and ceilings per granularity?*

The limits on this endpoint of the legacy Usage and Cost API, for Claude Console organizations, vary with `bucket_width`, the fixed interval used to aggregate usage:

| `bucket_width` | Default buckets | Maximum buckets |
| --- | --- | --- |
| `1m` | 60 | 1,440 |
| `1h` | 24 | 168 |
| `1d` | 7 | 31 |

In time terms, minute buckets default to one hour and top out at one day. Hourly buckets default to one day and reach one week, and daily buckets default to a week and reach 31 days. The endpoint also paginates: when `has_more` is `true`, send the `next_page` value as `page` in the following request.